`s3_session_store.py` is the S3 reference `SessionStore` adapter in the Claude Agent SDK for Python, offered as example code and not maintained for production. It stores transcripts as JSONL part files:

```
s3://{bucket}/{prefix}{project_key}/{session_id}/part-{epochMs13}-{rand6}.jsonl
```

Every `append()` call writes a new part. `load()` lists the parts, sorts them and concatenates them. When a session has more than 1000 part files, `load()` paginates correctly, but its latency grows linearly, so periodic compaction is worth considering.